**I've managed websites for years and I'm wary of tools that edit things on their own. If I add Hermoso SEO & AI Search to Claude, could it push a post live or alter something before I've seen it?**

According to the plugin's listing in the Claude marketplace, it won't. The wording is: "Every publish and change is previewed and runs only after you approve it." That statement covers both kinds of action you mention, publishing and changing, and it applies to every one of them. As the listing for Hermoso SEO & AI Search describes the order of events, a preview comes first, your approval follows, and the action runs only then. A blog post that the plugin has written, for example, is published after you approve it.